`last_assistant_message` means something different depending on the Claude Code hook event that delivers it. For `Stop` and `SubagentStop`, it carries Claude's conversational output. For `StopFailure`, the event that runs when an API error ends a turn, the field is optional and holds the rendered error text that appeared in the conversation, which is the API error string itself:

```json
{
  "hook_event_name": "StopFailure",
  "error": "rate_limit",
  "last_assistant_message": "API Error: Rate limit reached"
}
```